# Four Levels of Competitor Compared

The competitive-brief skill, in the product-management plugin of Anthropic's anthropics/knowledge-work-plugins repository, defines the competitive set at four levels: direct competitors, indirect competitors, adjacent competitors and substitute solutions.

| Level | Definition in the skill | Typical cases |
|---|---|---|
| Direct | Same problem, same users, same way | Products that appear in your deals, customer comparisons and review site matchups |
| Indirect | Same problem, solved differently | Spreadsheets versus a dedicated project management tool; non-consumption |
| Adjacent | Not competing today, but could | Similar companies, larger platforms, niche startups |
| Substitute | An entirely different way to meet the underlying need | Hiring a person, using Excel or email, outsourcing |

Direct and indirect competitors both address the same problem, and method is what separates them. Customers actively evaluate direct competitors against your product, while an indirect one takes another approach to the same user need. The indirect level also includes "non-consumption", the skill's term for cases in which the competitor is doing nothing or using a manual process.

Time is what sets adjacent competitors apart, since they are potential rivals and not current ones. The skill lists three kinds: companies with similar technology, customer base or distribution that could expand into your space, larger platforms that could add your functionality as a feature, and startups attacking a niche that could grow into your core market.

Substitute solutions need not be comparable products at all. A user may hire a person instead of buying software, rely on a general-purpose tool such as Excel or email instead of a specialized one, or outsource the process entirely.